Turning thinking off depends on the effort level for two models in the Claude Messages API. A request with `thinking: {"type": "disabled"}` succeeds at `high`, `medium` or `low` effort and draws a 400 error at `max` or `xhigh` on Claude Opus 5 and Claude Haiku 5.5. Left unconfigured, the pair uses adaptive thinking. Budget-based extended thinking, requested with the `"enabled"` type, is unavailable on either model and produces a 400 error.